A Syracuse University sophomore who works mornings wants a course about AI that meets on Wednesday afternoons and suits the career she has in mind. She can ask for that in ordinary words using Clementine, the university's natural language class search tool. According to Anthropic's case study, Clementine uses Claude Opus 4.6 to query millions of rows of enterprise data in real time. A request for an AI class on Wednesday afternoons returns results contextualized to the student's schedule and career goals. If she also wonders whether the class counts toward finishing her degree, that capability was still ahead when the case study was written: later phases, it said, will integrate transcripts and graduation requirements.